**Returning a Linux device to the standard Claude Desktop package**

Going back from the offline package of Claude Desktop on third-party (3P) changes what the device depends on. Components come from `downloads.claude.ai` once more, and tasks in the standard package on Ubuntu 24.04 or later require `virtiofsd`, found in the `universe` component of your mirror. To switch, drop your own apt source if it supplies the offline package, and add Anthropic's repository so the signature is checked by `apt`. The final command may be shown as a downgrade, which you should accept:

```bash
sudo apt update && sudo apt install claude-desktop/stable
```